A communications manager restyles slide decks in company colors every week and wants her AI agent to reuse one script for the job. Anthropic's article "Building agents with Agent Skills" (January 22, 2026) shows the pattern: a skill, a folder of instructions and scripts, carries the script as a tool.

```python
# anthropic/brand_styling/apply_template.py
import sys
from pptx import Presentation

if len(sys.argv) != 2:
    print("USAGE: apply_template.py <pptx>")
    sys.exit(1)

prs = Presentation(sys.argv[1])
for slide in prs.slides:
    ...
```

The script takes one `<pptx>` argument and otherwise prints its usage line and exits. The skill's `slide-decks.md` lists the colors and simply points to the script:

```markdown
## Anthropic Slide Decks
- Intro/outro slides
  - background color: `#141413`
  - foreground color: oat
- Section slides:
  - background color: `#da7857`
  - foreground color: `#141413`

Use the `./apply_template.py` script to update a pptx file in-place.
```

Anthropic's reasoning is that code is self-documenting, modifiable, and doesn't need to be in context at all times.